**What does the playground plugin in Anthropic's claude-plugins-official repo actually do?**

It gives Claude a skill named `playground`, whose instructions are titled "Playground Builder". With that skill, Claude creates interactive HTML playgrounds. The skill describes these as self-contained single-file explorers that let users do three things: configure something visually through controls, see a live preview of the result, and copy out a prompt. The plugin lives in Anthropic's claude-plugins-official GitHub repository under `plugins/playground`, and the skill's instructions are in `plugins/playground/skills/playground/SKILL.md`. According to the plugin's README, adding the plugin to a Claude Code configuration enables the skill.